Recruiters keep replying to Amara's automated weekly roundup with small complaints: a wrong contact here, an irrelevant item there. She fixes each message by hand, and the same mistakes return the next week.

Anthropic field marketer Adam Ward handles corrections differently. According to him, the weekly marketing briefing he built with Claude Code became useful when recipients started sharing feedback and each correction became an explicit rule in the prompt, the written instructions Claude follows.

One seller, for instance, flagged an engineering VP recommended for a workshop aimed at knowledge workers. Contact titles are now checked against an event's intended audience, and mismatches are dropped. By the end of the first week, the prompt held nine content rules, each traced to feedback from a seller or a manager.

Amara's equivalent step is to write every complaint into her instructions as a stated rule.